Sessions in Claude Desktop may wait for a configuration server when two inference connections disagree. This happens on a device that sets an inference connection of its own while also using bootstrap remote configuration, after the server has named a connection that differs from the device's. The waiting was introduced in v20.24353.0 (2027-01-05) as a change to the `bootstrapUrl` setting.